# Code review: a reporting job for the Claude Enterprise Analytics API (Python)

The submitted file configures two reports. The constants are the author's own, read by their scheduler.

```python
REQUIRED_SCOPE = "read:analytics"

# Cost report: finalize last month's totals
FINALIZE_ON_DAY = 1

# Plugin adoption report
PLUGIN_POLL_HOURS = 1
PLUGIN_QUERY = ""  # org-wide totals
```

**`REQUIRED_SCOPE`: correct.** Add a setup comment saying who issues the key: the organization's Primary Owner creates it with this scope under Organization settings > API.

**`FINALIZE_ON_DAY`: too early.** Cost and usage data typically lands in about four hours (occasionally up to 24), so numbers will exist on the 1st. They aren't final, though, since revisions can continue until seven days after the month ends. Query for final totals only once that window has closed.

**`PLUGIN_POLL_HOURS`: wasteful.** Plugins is an engagement endpoint, like users, skills and connectors. These update once a day with about a one-day lag, so hourly polling mostly returns the same data.

**`PLUGIN_QUERY`: answers the wrong question.** The ticket asks which team members actually invoked the plugin we rolled out, and org-wide totals can't show that. The skills, plugins and connectors endpoints each accept `group_by[]=user_id`, returning one row per user per skill, plugin or connector. They also support grouping by RBAC (role-based access control) group or product surface, and filtering to one item by name, which would narrow this report to our plugin.

Suggested revision:

```python
REQUIRED_SCOPE = "read:analytics"  # key created by the Primary Owner
FINALIZE_ON_DAY = 8                # after the seven-day revision window
PLUGIN_POLL_HOURS = 24
PLUGIN_QUERY = "group_by[]=user_id"
```